Which Claude model, effort level and architecture should a code-fixing agent use in production? The answer comes from its own logs. Sample tasks in proportion to real traffic, score them with checks such as passing tests, and note the cost of each. Run the model tiers at several effort levels. A second model enters only if more effort cannot close a visible gap, followed by a re-run. The best option then runs in shadow on part of the traffic before cutover, and the suite stays active. That sequence is Anthropic's method for measuring on your own workload.